# Decision guide: may I raise this topic in an MCP working group call?

A Model Context Protocol (MCP) working group call is a Project Meeting, the MCP Antitrust Policy's term for project-related or sponsored meetings, conference calls, and other forums. Gatherings of actual or potential competitors carry a risk of improper disclosure or discussion and of other anti-competitive behavior, so the policy bars certain subjects. Participants must not discuss or exchange information on them, in fact or in appearance. Test your topic against these questions, and leave it out if any answer is yes.

**Does it concern one company's pricing?** Current or projected prices, price changes, price differentials, markups, discounts, allowances, and terms and conditions of sale (credit terms included) are barred. Data that bear on prices, such as profits, margins, or cost, are barred too.

**Does it concern pricing across the industry?** Industry-wide pricing policies, price levels, price changes, and differentials are off limits.

**Does it concern industry supply?** Actual or projected changes in industry production, capacity, or inventories may not be discussed.

**Does it concern bidding or contracts?** The ban covers bids and intentions to bid for particular products, procedures for responding to bid invitations, and specific contractual arrangements.

**Does it reveal one company's product plans?** Plans for the design, characteristics, production, distribution, marketing, or introduction dates of particular products are excluded, along with proposed territories or customers.

**Is it a sensitive business matter?** Confidential or otherwise sensitive business plans or strategy stay out of the meeting.

These questions cover only part of the prohibited list. The policy also restricts discussion of individual company costs, market shares, and certain supplier and customer matters.